Memory, skills, and connected apps that a person already has in a Claude account come along into Anthropic's new app where Claude acts as a proactive agent. Anthropic's changelog stated this carry-over in its October 21, 2026 entry, which announced the app as a research preview for Pro, Max, and Ultra plans under the name Claude Duet.